**Q: My Claude API agent's last response completes in a few seconds, yet people say jobs drag on. Where should the stopwatch start and stop?**

Start it when the task begins and stop it when the task is done. Time to finish, which some people call TTLT, is how long until a response is complete, and for a single request that is the end of the story. An agent makes many requests in a loop, so the finish time of its last response covers only a slice of the wait.

For an agent, the wait that matters is the whole task: every call in the loop, plus everything between those calls. The gaps include things like tool execution and your own processing, which a timer around one API call never sees.